A developer automating appointment entry in a veterinary clinic's desktop scheduler captures the whole screen after every click and keystroke, then attaches the image to each reply he sends Claude. Most of those images are unnecessary.

With the computer toolset (`computer_toolset_20260801`), the GA form of computer use on the Claude API, only results for the `screenshot` and `zoom` member tools need an image. For the other actions, such as `left_click` or `type`, the text `OK` suffices.

Two rules govern the replies. The application returns one `tool_result` per call, all in the next `user` message, and every `tool_result` echoes `"toolset_name": "computer"`. If one turn contains `left_click`, `type` and `screenshot` calls, the next `user` message holds three results. The first two can say `OK`, the third carries the screen image, and all three include the `toolset_name` field.